**Each session of ours processes a different set of documents. With tools running on our own hardware, how do those documents get to the agent?**

You stage the files for the session. That is the route Claude Managed Agents (beta) offers for giving a session on a self-hosted environment its own input files. A self-hosted environment is one where a worker process on your infrastructure executes the agent's tool calls.

Attaching the documents as `file` resources won't get you there. Self-hosted environments support only the `memory_store` resource type, and the API rejects a session that includes a `file` resource with a 400 error. A `github_repository` resource is refused in the same way, so putting the documents in a repository and attaching that doesn't help either.